The meal plan example in the Claude Academy course on Claude with Google Cloud's Vertex AI includes a measured result for clear and direct prompting. Its evaluation score jumped from 2.32 to 3.92 after just the opening line was restructured. The original prompt asked, "What should this person eat?" and the revision read, "Generate a one-day meal plan for an athlete that meets their dietary restrictions."